`budget_tokens` sets a token budget for thinking, and adaptive thinking on the Claude API doesn't take one. Adaptive thinking is the mode where Claude skips thinking on requests it can answer directly. Including the field alongside it returns this error:

```text
thinking.adaptive.budget_tokens: Extra inputs are not permitted
```

Remove `budget_tokens` from the request and set effort in its place.